**Q: Someone in my founder group said Claude Startups members can get as much as $45,000 in deals from partner companies. That sounded high to me. Is the number real?**

The number is real, and it is an upper limit. Under the expansion Anthropic announced on October 6, 2026, Claude Startups members can get up to $45,000 in discounts and credits from partners in the new Claude Startup Stack. The value comes as partner discounts and credits, and it is listed separately from the one-time $1,000 credit that members can get for the first-party Claude API through the Claude Console.